Two separate administrator needs were covered by the Claude Desktop release of 2026-06-02, v1.10628.0: naming the endpoint for an organization's plugins, and deciding whether Auto mode is allowed. The endpoint is a string, set through the MDM key `organizationPluginsUrl` in a plist or the registry. Permission for Auto mode is true or false, and its MDM key is `autoModeEnabled`, which was changed again in v20.24353.0 (2027-01-05).